**Which of the three Claude build paths is the "best" one?**

*Total newcomer. I keep seeing Messages API, Agent SDK and Managed Agents, and I assumed they were basic, better and best.*

They aren't quality tiers. The three paths differ in how much control you keep and how much of the implementation you offload to Anthropic, so that is the question to ask about your project.

At the control end is the Messages API: you write the agent loop and run your own tools and infrastructure. At the offloading end is Claude Managed Agents, where Anthropic hosts the loop, tool execution and runtime. The Claude Agent SDK occupies the middle, providing the loop and tool execution in a process you operate.